**Q: I administer a Claude Enterprise organization and would love to script our Claude Tag setup. When did the Anthropic CLI start covering it, and can it set a Bundle's instructions?**

Coverage in the Anthropic CLI (`ant`) began in October 2026 and grew over the next month:

- **2.3.0 (2026-10-23)** added Claude Tag endpoints for Claude Enterprise organizations.
- **2.9.0 (2026-11-10)** added `reply_mode` to Claude Tag Slack channel settings.
- **2.10.0 (2026-11-16)** added Update Bundle, which sets a Claude Tag Bundle's instructions, and returned instructions on Bundle. It also let the CLI fill Claude Tag bundle and target IDs from output.

For setting a Bundle's instructions, then, you need version 2.10.0 or later.